**Checklist: retiring finished sessions on self-hosted Claude Managed Agents (Docker Compose)**

Use this routine when the disk is getting low but isn't yet full. It covers both reclaiming space and deleting sessions that use a memory store.

**Before any API call**
- Point your client at your own server. cURL samples need `$ANTHROPIC_BASE_URL` in place of `https://api.anthropic.com`, or the request carries your credential to Anthropic.

**To reclaim space**
- Copy what you need from sessions that are finished or past the idle limit. The cleanup below deletes their files for good.
- Archive the finished sessions from your API client.
- With a custom project name, export it as `COMPOSE_PROJECT_NAME`.
- In the directory containing `docker-compose.yml`, run:

```bash
docker compose exec sandbox cma-clean-workspaces now
```

This removes the volumes of sessions that are archived or past the idle limit. Pruning Docker volumes is not a substitute, because it can delete files that belong to live sessions.

**To delete a session that uses a memory store**

The sandbox needs time to save its last memory changes, and anything unsaved at deletion is unrecoverable. Keep this order:

1. Wait for the session to leave the `running` state. Otherwise, the server can refuse to archive it.
2. Copy any `/workspace` files worth keeping, since archiving removes the volume.
3. Archive the session.
4. Let 2 minutes pass.
5. Delete the session.

**If the disk is already full**

Stop here and switch to full-disk recovery. Session volumes share Docker's disk with the database, so PostgreSQL can stop within minutes.